**Decision guide: share or publish a skill in Claude (Team and Enterprise plans)**

A skill is a set of specialized knowledge and workflows that Claude can use. After creating one on a Team or Enterprise plan, you have two ways to get it to colleagues. Sharing gives it to specific people or groups and leaves you in control. Publishing submits it to the organization's library and hands it over to the organization.

| Question | Share | Publish |
|---|---|---|
| Who receives it? | Named colleagues, or a group on Enterprise plans | The organization's library |
| Who controls it? | You | The organization |
| How do updates reach users? | Automatically, at their next use | You publish again |

**Choose sharing** when the audience is limited and you want your edits to reach it directly. Recipients can enable and use a shared skill, but it is view-only, so they can't change its contents. You can revoke a person's access whenever you like, and access ends automatically for anyone who leaves the organization. Sharing works in chat and in Cowork.

**Choose publishing** when the entire organization should be able to get the skill. Where review isn't required, the skill goes into the library and everyone in the organization can install it. One condition can delay that: with security scanning turned on, the skill stays unlisted for others until it passes the scan, which usually takes a few minutes.

Consider how often the skill will change. Each update to a published skill is a new publication that goes through the same review as the first. Until that update is approved, everyone using the skill remains on the approved version.